**Can I stop tracking a Claude Managed Agents workflow run once its ended event arrives, or might the failure notice trail in afterward?**

For a run that ends in error, the failure notice comes first. In a Claude Managed Agents (beta) session whose agent has dynamic workflows turned on, such a run gets `workflow_run.error`, carrying the same error, before its `workflow_run.status_ended`. By the time you handle the ended event, that error event has already been sent.

The mistake to avoid is the opposite one: dropping the run as soon as `workflow_run.error` appears. For a run ending in error, the ended event still follows, with a `result` whose `type` says how the run ended. Match the two events by `workflow_run_id`.